Before trusting a tool with the company's staff manual, a general counsel wants to see the order in which it works through an edit. The handbook-updates skill in Anthropic's employment-legal plugin, published in the anthropics/claude-for-legal repository, sets out five steps for Claude. Step 1 is to get the change: what is changing, the new language and why. Step 2 diffs that language against the current handbook. Step 3 finds cross-references to the changed policy elsewhere in the handbook. Step 4 assesses the impact on state supplements, which modify handbook policies for particular states. Step 5 is the promise check, which asks whether the change reduces something the old version promised. The results go into one output containing the diff, two impact tables, the promise check and a ready-to-publish checklist.